**Linking went through, yet every charge to this customer fails**

When a customer has approved your OAuth app and all the Claude API requests billed to them are nonetheless refused, ask how they pay for Claude. Organizations that are billed through a cloud marketplace, meaning AWS, Google Cloud, or Azure, can't fund another app's usage. Some are turned away during linking and others only at request time. In Linked billing, a beta part of Claude Platform OAuth, being connected and being billable are separate matters for these organizations.